Rafael's automation script has two nearly identical loops, one for single-shot agent calls and one for replies inside an ongoing session, and every fix has to be made twice. In the Python Claude Agent SDK, he needs only one loop. Both `query()` and `ClaudeSDKClient.receive_response()` return an `AsyncIterator[Message]` that terminates after a `ResultMessage`, so a single helper can consume either:

```python
from collections.abc import AsyncIterator
from claude_agent_sdk import Message, ResultMessage

async def collect(stream: AsyncIterator[Message]) -> None:
    async for msg in stream:
        if isinstance(msg, ResultMessage) and msg.is_error:
            raise RuntimeError(msg.result)
```

The Claude Cookbook vulnerability detection notebook (April 2026) factored out a fuller `collect` helper of this kind because it runs the loop four times: threat-model bootstrap, threat-model interview, find and triage. Rafael passes either kind of stream to his helper, and the `async for` loop ends after the `ResultMessage`.